**Q: We run the self-hosted Agent Proxy on Google Cloud. Must it use the metadata server for its identity, and can I give that server's DNS name?**

It doesn't have to. Set `GOOGLE_APPLICATION_CREDENTIALS`, which has no default, to the path of a credential file, and Claude Code's self-hosted Agent Proxy uses that file for its Google Cloud identity in place of the metadata server.

A DNS name won't work for the metadata server. `GCE_METADATA_HOST` takes the server's IP address with an optional port, defaults to `169.254.169.254`, and refuses a host name. An IPv6 address goes in brackets. The proxy doesn't send session traffic to this address.

```bash
export GOOGLE_APPLICATION_CREDENTIALS=/etc/agent-proxy/gcp-credentials.json
```